**I'm new to this plugin. Can the alternatives brief give me a sense of where a fund's value or return is heading next year?**

It can't. The alts-brief skill in the Claude for Financial Advisors plugin does no forecasting of NAV (net asset value) or IRR (internal rate of return). Claude is instructed to report only actuals, exactly as the platform that holds the position reports them. The skill's wording is direct: "Never estimate future NAV, project IRR, or otherwise forward-look." So the brief shows what iCapital, Addepar or CAIS has on record for a client's alternative investments, with no projected values beside those figures.